To see a client's emails, meetings, documents and invoices together instead of searching an inbox, a freelancer can ask Claude once Bonsai is connected. The same area covers adding new contacts, adding companies and keeping notes. In the Claude marketplace listing for the Bonsai plugin, this feature is called CRM, short for customer relationship management, and it is the first of the key features shown.